**I put together the same status update and team deck from scratch all the time. Can Claude take over the first draft, or is it only good for chat answers?**

Claude can produce the deliverable itself. A status doc, team deck or one-pager that you usually assemble by hand can begin as an artifact, which is an output that opens in its own window beside the conversation and stays editable. On paid plans, Claude Docs makes living documents, Claude Slides makes presentations, and Claude Design makes visual work such as one-pagers. On Team and Enterprise plans, your admin needs to have those experiences turned on.

Name the deliverable in your request. "Summarize our Q3 results" brings a chat reply, while "turn our Q3 results into a one-page doc for the leadership team" brings an artifact.